**The pods are up, so the `mcp-tunnel` Secret from setup is leftover junk, right? This is a Claude Enterprise MCP tunnel on Kubernetes.**

It's still in use if you chose the **Setup token** or **Your own CA** option. In those installs, the `mcp-tunnel` Secret holds the certificate authority (CA) key that renews the proxy's server certificate, so it has to stay.

Other Secrets to keep:

* `tunnel-connect`, whichever certificate option you chose
* `tunnel-ca`, while `values.yaml` names it (**Your own CA**)
* `tunnel-tls`, while `values.yaml` names it (**Your own server certificate**)

The Secret that a running install can lose is `tunnel-setup`, which stores the setup token.